**Adapting Claude 3 Haiku to a custom task**

For custom tasks, a Claude Cookbook tutorial from August 2024 walked through finetuning one step at a time. Its scope was specific: the model was the older Claude 3 Haiku, and the platform was Amazon Bedrock. Readers searching the Cookbook's Fine-Tuning category will find it under the name "Finetuning Claude 3 Haiku on Bedrock".